**Four misconceptions about JSON outputs in the Claude Python and TypeScript SDKs**

JSON outputs are the structured-outputs feature that makes Claude's reply follow a JSON schema. These beliefs about them are wrong.

**"It only works on Opus-class models."** Sonnet and Haiku models support it too: Claude Sonnet 5.6, Claude Sonnet 5.5, Claude Sonnet 5, the earlier Claude Sonnet 4.6, Claude Haiku 5.5 and Claude Haiku 4.5.

**"`output_format` is the API's name for the setting."** The canonical API-level parameter is `output_config.format`. Some SDK methods, such as `.parse()`, also accept `output_format` as a convenience.

**"The API enforces my length and range rules."** The keywords `minLength`, `maxLength`, `minimum`, `maximum` and `multipleOf` are not supported in these schemas. When you define the shape with a Pydantic model in Python or a Zod schema in TypeScript, the SDK removes those constraints from what it sends and validates them client-side. A raw schema placed in `output_config` gets no such treatment and goes out exactly as written.

**"If the SDK raises nothing, every field is filled in."** Dictionary fields break this assumption. A Python field typed `dict[str, float]`, or a TypeScript field built with `z.record()`, is sent as an object with no keys. It comes back as `{}` and no error is raised. If the keys are known, list them as properties. If they vary, ask for an array of pairs:

```json
{
  "type": "array",
  "items": {
    "type": "object",
    "properties": {
      "key": {"type": "string"},
      "value": {"type": "number"}
    },
    "required": ["key", "value"],
    "additionalProperties": false
  }
}
```

Your code can rebuild the dictionary from those `{key, value}` items after parsing.